**Showing Claude sample inputs for a complicated tool**

Some tools take nested objects, format-sensitive parameters or otherwise complex inputs. For these, first write the clearest description you can, since that matters most. Then consider adding concrete input objects that demonstrate correct use, each conforming to the JSON Schema in the tool's `input_schema`. A Claude API tool definition accepts such samples as an array in the optional field named `input_examples`.